The field named `period_to_date_spend` accompanies each member's cap in Spend Limits API responses and reports how much that Claude Enterprise member has spent so far in the period. Its value is a decimal string in minor units, such as cents. One value is ambiguous: `"0"` can show up for someone who is actively using Claude, because the field falls back to `"0"` and raises no error while the spend reading is temporarily unavailable. Read it as informational. The Spend Limits API serves Claude Enterprise organizations only, not Claude Platform (Claude Console) organizations.